**What wording should I send to get a Claude 4.6+ model to finish a response that got cut off mid-stream?**

Send a new Messages API request with a user message like this one:

```text
Your previous response was interrupted and ended with [previous_response]. Continue from where you left off.
```

Replace `[previous_response]` with the partial response you saved before the error. The message does two jobs: it shows the model what it had written, and it gives an explicit instruction to carry on. This is a sample prompt for Claude 4.6 and later models, where the partial text belongs in a user message. Claude 4.5 and earlier models take the partial text at the start of an assistant message instead.